**Two policies on one laptop**

Priya manages developer laptops at a logistics company. She had already deployed a `managed-settings.json` file for Claude Code, and she has now set folder and network limits in Claude Desktop on third-party (3P). In Code, the app's embedded Claude Code interface, those limits have no effect.

Claude Code treats her file as the administrator policy and, by default, ignores the managed policy values that Claude Desktop supplies. To apply both, Priya adds `parentSettingsBehavior` to the Claude Code managed settings that she deploys:

```json
{
  "parentSettingsBehavior": "merge"
}
```

Claude Desktop's policy values are then layered under her Claude Code policy. The key requires Claude Code v2.1.133 or later, which Claude Desktop on 3P includes. One case is excluded: Claude Code never merges the output of a `policyHelper` with Claude Desktop's values.